**Q: Our QA bot clicks through a web app with Claude's computer use tool, and a model change now gives a 400 on the tool version. Is swapping one string enough?**

Not if you move to the toolset. A Claude model that rejects your computer use tool version leaves you two routes.

The first is the computer use toolset, available on models that support it. Replace `computer_20251124` or `computer_20250124` with `computer_toolset_20260801`. That rename is only the first step, and the other changes in the migration from `computer_20251124` still have to be made afterward.

The second is an earlier tool version. Send the one listed for your specific model and platform, if such a version exists; there may be none.

Adding the rejected version's beta header isn't a third route, since the 400 is returned even with it.